A template that any department at Cox Communications could adopt was the payoff Eric Pace anticipated, provided the pattern was proven first. Speaking to Anthropic in a June 25, 2026 Q&A, Cox's Head of AI said the company wanted three months of upcoming work to reveal what the following three years could look like. The work he meant was the prospect-to-order agentic function that Cox was building for business-to-business (B2B) marketing.